**Deterministic alerting, mixed escalation**

Alerting is deterministic, and on-call escalation can follow either a deterministic or an agentic path: that is the key takeaway CI engineer Sachin Malhotra drew in August 2026 about incident detection at Anthropic. People as well as alerts can start the process. Any employee may open an incident on an internal page, and one marked as CI infrastructure gets its own provisioned Slack channel. CI team members may also post an issue in the on-call channel. Both routes reach the team's on-call Claude, which runs on Claude Tag.